Kenji leads a small team making a study tool for engineering students. They upgraded ClaudeForFoundationModels to version 0.2.0 in mid-September and assumed that it carried every model they might want. Now Kenji would like to test `claude-opus-5-5` on worked problem explanations, and he finds that their version lacks it.

The model arrived one release later. Version 0.2.1 of ClaudeForFoundationModels, the package in the anthropics/ClaudeForFoundationModels repository, was released on 2026-09-22 and added `claude-opus-5-5`. The step Kenji needs is an update from 0.2.0 to 0.2.1. He should also keep two close identifiers apart: `claude-opus-5` had been added earlier, in version 0.1.4 on 2026-07-24, while `claude-opus-5-5` is a separate model entry that first appeared in 0.2.1.